**Q: We're on a smaller Claude plan and I mostly use the Claude Console. Can I use the Claude Tag API to manage things from there?**

No. The Claude Tag API is in beta and is available to Claude Enterprise organizations only. Its job is to manage Claude Tag in Slack.

The Console angle is also a mix-up worth clearing. Claude Tag is a claude.ai product. It has no relation to the Claude Console, and none to Claude Platform organizations, Claude Platform workspaces, or API usage. So the organization that matters here is your Claude Enterprise organization in claude.ai, and having a Console account doesn't qualify you for this API.